`CLAUDE_CODE_EVEN_MORE_DANGEROUSLY_SKIP_PERMISSIONS`, the variable that turns off Claude Code's prompt for `rm` and `rmdir` on critical paths in `bypassPermissions` mode (v2.1.311 or later), is read from the launch environment only. Claude Code ignores it in the `env` block of a settings file. Set it in a shell and start `claude` from that same shell, as on macOS, Linux or WSL:

```bash
export CLAUDE_CODE_EVEN_MORE_DANGEROUSLY_SKIP_PERMISSIONS=1
claude --permission-mode bypassPermissions
```

Deletes such as `rm -rf ~` can then run unasked, so do this only in an isolated environment whose contents you can afford to lose.